**Writing new Go code against Claude. `option.WithConfig` or `option.WithConfigQuiet`? I see both in our older services.**

Choose `option.WithConfig`. In v2 of the Anthropic Go SDK, the version that uses API version `2026-10-21`, the two options do the same thing and `option.WithConfigQuiet` is deprecated. The quiet variant existed to suppress a warning that v1 logged, and v2 no longer logs that warning, so it has nothing left to silence. In your older services you can swap it for `option.WithConfig` once they are on v2. Keep in mind that `option.WithConfig` is a credential option: combining it with another, such as `option.WithAPIKey`, in `anthropic.NewClient` makes every request from that client fail.